Break reminders and quiet hours that you configured in Claude under **Settings > Wellbeing** (**Settings > Time and focus** in the older layout) remain as they are when you stop getting usage summaries, and so does your chat history. The summary in question is Claude's monthly recap on the Reflect page, available on Free, Pro, Max and Ultra plans. Switching it off also does not end the recording of how long you have Claude open.